Session refresh on the Claude web app happens automatically when you are active. A session is the logged-in period created by signing in at claude.ai, and it lasts 28 days. If you take any action on claude.ai, even one as small as reloading the page, the session is refreshed every hour so that it runs for 28 days from that point in time.